The `--org` flag of `axt-verify`, Anthropic's verifier for the beta Access Transparency transparency log, takes an organization UUID. From it the tool derives the log's origin, the fixed string `axt.anthropic.com/<your organization UUID>`, and it rejects any checkpoint (a signed statement of the log's contents) whose origin line differs. With a parent-organization key, you run one copy for each child organization, and every copy gets its own `--org` and `--state` file. Take each UUID from the Claude Console, not from the Compliance API responses you are verifying.